**Refused after relinking, with status `connected`**

A customer links again, their status shows `connected`, and requests billed to them still fail with `401 authentication_error` or 403 `user_profile_billing_not_authorized`. One explanation in the Claude Platform OAuth linked billing beta is a leftover credential. Each access token is bound to the connection it came from, meaning the specific link between the customer's Claude organization and your user profile. When your app keeps sending a token from an earlier, ended connection, either error can result. Replace the stored token with the new connection's access token.